Exercise, sleep, weight, water, mindful time, basal body temperature, menstrual flow and notes are the eight kinds of non-meal entry that a Levels user can log while chatting with Claude. Meals can be logged from the chat as well. The capability belongs to the Levels connector, the Claude marketplace listing that brings a user's Levels glucose, meal and lab data into Claude.